Order matters when risk detection stops working on a self-hosted Claude Managed Agents server: the log search comes first, and any restart comes after it. To look for a string such as `call failed` or `waits for an open run`, Docker Compose users get the output from `docker compose logs migrate cma-server`. Kubernetes users get it from `kubectl -n cma-server logs -l anthropic.com/role=server --tail=-1 --prefix`.